Ryan Law, Senior Principal Software Engineer at Grab, is the featured speaker of "Back to Individual Contributor (IC)", a guest lecture listed on Anthropic's claude.com site for December 17, 2026. He had been Head of Engineering at Grab and moved from that position back to an individual contributor (IC) role, one outside people management. According to the webinar listing, that change was not his first switch between the manager track and the IC track.